CLI, client SDK, Terraform provider, and library or integration are the four categories into which Anthropic sorts its official Claude API tooling. The CLI is `ant`, used for shell scripting and interactive work. Client SDKs are general-purpose Messages API clients. The Terraform provider, `anthropics/anthropic`, manages Claude Platform resources such as workspaces and agents as code. Libraries and integrations are packages and compatibility layers that present Claude inside another framework's API surface instead of exposing the Messages API directly.